A spinner has been turning for ten minutes in a brewery's batch-log assistant. Claude asked for a command that waits for typed input, and the shell that runs Claude's commands is stuck behind it. With the Claude API's bash tool (`bash_20250124`), the timeout is the application's responsibility, because the application owns the shell process. A complete implementation gives each command a deadline and does three things when a command hangs: it times out, it kills the shell along with every process that shell started, and it restarts the session.

In Python, launching bash with `start_new_session=True` puts it in its own process group so all children can be killed. The restarted session begins clean, without the earlier working directory or environment variables. The application then tells Claude what happened by returning a `tool_result` with an error message and `is_error` set to `true`.